**Is Analytics Chat out of testing yet, and which Claude plan includes it?**

Analytics Chat is generally available, and it comes with the Claude Enterprise plan. Anthropic announced this in the Claude changelog, in an entry titled "Analytics Chat is now generally available." The entry is filed under the IT and admins department and lists Enterprise as the account type. The feature lets people on that plan ask Claude plain-language questions about their organization's usage and get back a chart, table or stat card. It is on by default.